`oauth.enterpriseManaged` is a boolean under "Bring your own client" OAuth in a Claude Desktop on 3P `managedMcpServers` entry. It has the organization's identity provider confirm each person to the remote MCP server, so nobody presses Connect. If the provider cannot do so, they press Connect. The setting requires `clientId`, one `authorizationServer` and an API `scope`, all obtained from the connector's service.

```json
"oauth": {
  "clientId": "<client-id>",
  "authorizationServer": ["<issuer-url>"],
  "scope": "<api-scope>",
  "enterpriseManaged": true
}
```